Context editing is not always a saving, and on a short agent run it can add cost. Anthropic applied it to a 20-issue triage job on Claude Sonnet 5 on August 19, 2026, with prompt caching and input trimming (image resizing and tool search) enabled. It was configured to clear no fewer than 2,000 tokens after the prompt exceeded 20,000, while preserving the three latest tool uses. Averaged over three runs, the job cost 73% more than the $0.42 USD it cost with no lever added.